Some projects turn HTML into PDF reports, scrape websites to extract data, or run headless tests in CI environments. All three fall under headless browser automation and web scraping in the MCP (Model Context Protocol) reference of the claude-automation-recommender skill, found in the Claude Code Setup plugin of anthropics/claude-plugins-official. The server that the skill recommends for these needs is Puppeteer MCP.